**`AssistantMessage` in the Claude Agent SDK: default delivery**

`AssistantMessage` is the message type that the Claude Agent SDK uses for finished output. By default, the SDK yields one complete `AssistantMessage` for each non-empty content block, such as a text block or a tool call, and it does so only after Claude has finished generating that block. Nothing from the block reaches your code while it is still being written. Incremental updates for text and tool calls require a separate feature, partial message streaming, which you have to turn on.